# Worked example: a long Claude Code session from full context to fresh start

A developer has spent the afternoon in a Claude Code CLI session named with `/rename auth-refactor`, and the conversation has grown long.

She begins with `/context`, which shows what is currently consuming the context window. To free space without leaving the session, she compacts. The command `/compact [instructions]` replaces the history with a summary, and the optional instructions say what the summary should focus on:

```text
/compact focus on the token refresh changes
```

An hour later the work is done, and she wants a readable copy of the conversation:

```text
/export auth-notes.txt
```

Giving a filename skips the `/export` menu, which otherwise offers to copy the conversation to the clipboard or save it as a plain-text file. On v2.1.327 or later, `auth-notes.txt` can't already exist, so a second export needs a different filename.

Next she wants an empty context, which `/clear` provides while saving the previous session. The form she types decides where the names end up:

- `/clear` alone: the new session keeps `auth-refactor`, since she set that name herself with `/rename` (a name from `--name` behaves the same way). An AI-generated session title would not carry over.
- `/clear auth-done`: the session she is leaving is named `auth-done`, and the new session starts unnamed.

Her next task is unrelated, so she runs `/clear auth-done`. If she needs the old conversation again, `/resume` reopens it, as does the rewind menu's previous-session entry while she stays in the same Claude Code process.